Static content, in Claude prompt caching, means tool definitions, system instructions, context and examples, and its place is the beginning of the prompt. The `cache_control` parameter marks where that reusable content ends, as in this Messages API request body:

```json
{
  "model": "claude-opus-5-6",
  "max_tokens": 1024,
  "system": [
    {
      "type": "text",
      "text": "Instructions, context and examples...",
      "cache_control": { "type": "ephemeral" }
    }
  ],
  "messages": [{ "role": "user", "content": "What are the key terms?" }]
}
```

A single breakpoint like this can stand alone, since automatic prefix checking locates the longest prefix that a prior request already wrote to the cache.